The address `mcp.windsor.ai` is what Claude's Windsor.ai e-commerce plugin connects to. That plugin, listed in the Claude marketplace as Windsor.ai for E-commerce, is for reporting on and updating stores, marketplaces and shopping feeds. Among the items its listing shows as included, the connector that points to this address is named Windsor Ecommerce.